Valid Claude API credentials can still be turned away by `ant apply`. The `ant` CLI's file-based resource command writes an organization and a workspace into its lockfile, `claude-lock.json`, and afterwards accepts only credentials that resolve to that same pair; the right organization with the wrong workspace is not enough. When you choose an identity for a pipeline, read those two values from the lockfile first. Then grant access to them through Workload Identity Federation, which is preferred in CI over a stored API key.